**`coverage` and `anomaly_flags` in asset-comps**

`coverage` is an object in `findings.json`, the research file of the asset-comps skill in Anthropic's anthropics/life-sciences repository. It counts the level 1 and level 2 competitors researched against their totals and lists `gaps`, as in this example:

```json
"coverage": {
  "level_1_researched": 5,
  "level_1_total": 5,
  "level_2_researched": 8,
  "level_2_total": 10,
  "gaps": ["drug X - missing efficacy data"]
}
```

A related field, `anomaly_flags`, appears in both `enumeration.json` and `findings.json` and records what failed or could not be found and why it matters.